**Avoiding a generic ladder in review drafts**

Performance review drafts should describe engineers in terms of their own organization's levels and competencies, not a generic career ladder. In Claude Cowork, a manager gets that result by supplying the organization's review framework: the file goes into the folder that Cowork works from, and the prompt asks for each review to be drafted "in our framework." All of the drafts then follow it.